Consider a history that holds reasoning from turns one, two and three, with no tool loop in progress. Omitting the oldest reasoning is permitted, but keeping turns one and three while removing turn two is not, since the removed block would sit between two kept ones. The Claude API is also strict within a response: altering, shuffling or partially deleting back-to-back reasoning blocks gives a 400 error. Such a sequence is a run of thinking blocks, and it must return intact.